Each time the product manager of a stationery webshop asks for one more label on customer feedback, the developer edits two places: a Python class and a prompt sentence that begins "Please return the following keys".

With structured outputs on Claude Platform, the field names can live in one place. Claude's response follows the JSON schema sent with the request, and the Python SDK takes that shape as a Pydantic class in `output_format`. The user message then carries just an instruction and the text:

```python
from pydantic import BaseModel

client = Anthropic()


class Classification(BaseModel):
    category: str
    confidence: float
    tags: list[str]
    sentiment: str


feedback_text = "Great product, but the delivery was slow."
response = client.messages.parse(
    model="claude-opus-5-6",
    max_tokens=1024,
    output_format=Classification,
    messages=[{"role": "user", "content": f"Classify this feedback: {feedback_text}"}],
)
```

The prompt never mentions category, confidence, tags or sentiment. Those four names appear only in `Classification`, after which "Classify this feedback:" and the comment are the entire message.